**Scenario: one project calls Claude, another holds the EFS bucket**

An approved platform serves Claude to its end customers through US multi-region endpoints on Google Cloud, using Enterprise Frontier Safeguards (EFS), which is in beta (Preview). It calls Claude from one project and keeps storage in a second, `example-efs-storage`. EFS permits this split for buckets and for the optional encryption key, provided both projects are linked in the Verification Portal.

The storage project gets its services first:

```bash
gcloud services enable \
  storage.googleapis.com cloudkms.googleapis.com iam.googleapis.com \
  --project=example-efs-storage
```

Next is the location. An EFS region is a group of endpoints, and region `us` requires its bucket in `us-west3`. The team settles the name now, because it must be globally unique and, like the location, is permanent. This `main.tf` is saved next to the `module` folder holding Anthropic's Terraform module:

```hcl
module "anthropic_cms" {
  source           = "./module/cms-setup"
  project_id       = "example-efs-storage"
  anthropic_org_id = "YOUR_ANTHROPIC_ORGANIZATION_ID"
  contents         = "records_transcripts_cases"

  buckets = {
    us = {
      name           = "YOUR_BUCKET_US"
      location       = "us-west3"
      endpoint_group = "us"
    }
  }
}

output "anthropic_enrollment" { value = module.anthropic_cms.enrollment }
```

Here `project_id` names the bucket's project, not the calling one, and `anthropic_org_id` is copied from the Claude Console's organization settings. The team signs in with `gcloud auth application-default login`, then runs `terraform init`, `terraform plan -out=efs.plan` and `terraform apply efs.plan`.

The US bucket serves one region only. Using Global endpoints (`global`) as well would mean another `buckets` entry located in `us-east4`, and EU multi-region (`eu`) one in `europe-west4`. A regional endpoint would mean asking the Anthropic account team first.